The plugin-dev command-development skill for Claude Code slash commands has seven reference files. They are frontmatter-reference.md (~1,200 words), plugin-features-reference.md (~1,800 words), interactive-commands.md (~2,500 words), advanced-workflows.md (~1,700 words), testing-strategies.md (~2,200 words), documentation-patterns.md (~2,000 words) and marketplace-considerations.md (~2,200 words). These files form the references layer of the skill, where its detailed specifications are kept.